**Before and after: refactoring an `anthropic_federation_rule`**

Suppose you inherit a Terraform configuration for the Claude API whose Workload Identity Federation rule was assembled by hand. It pastes the issuer and service account IDs as strings, matches the GitHub repository by name, and uses `applies_to_all_workspaces` although only the research workspace needs it. Rewritten for Anthropic's Terraform provider, it reads:

```hcl
resource "anthropic_federation_rule" "deploy" {
  name      = "research-deploy"
  issuer_id = anthropic_federation_issuer.github.id
  match = {
    claims = {
      repository_id       = var.github_repository_id
      repository_owner_id = var.github_repository_owner_id
      ref                 = "refs/heads/main"
      event_name          = "push"
    }
  }
  oauth_scope = "workspace:developer"
  target = {
    service_account = { service_account_id = anthropic_service_account.ci.id }
  }
  workspace_id = anthropic_workspace.research.id
}
```

1. **Pasted IDs became references.** `issuer_id` and `target.service_account.service_account_id` now point at resources, so Terraform destroys the rule ahead of the issuer or service account. The order is required: while an unarchived rule refers to either one, the API can't archive it.
2. **Names became IDs.** A repository name can pass to someone else after a rename or deletion, so the rule identifies the repository with GitHub Actions' `repository_id` claim. The owner, branch, and triggering event narrow the match further.
3. **The reach shrank to one workspace.** `workspace_id` is the better choice unless a rule truly must apply to every workspace in the organization.
4. **The scope stayed within what the API accepts.** Through the API, `oauth_scope` takes `workspace:developer` or `workspace:inference` and nothing else. If this team later needs an `org:admin` rule, or one with any other scope, that rule is managed in the Claude Console.